**How to build a Below-tier science scaffold under Rule R3**

Rule R3 in the science reference of the `k12-lesson-differentiation` skill, from the anthropics/k12-teacher-skills repository, tells Claude to teach up. Below-level students start at Observation → Representation with supports and then move into Explanation with a scaffolded CER frame, a CER being an explanation made of a claim, evidence and the reason the evidence supports it. At-level students begin at Representation → Explanation with a standard CER, and Above-level students go from Explanation to Extension.

**Find the prerequisite.** Take the disciplinary core idea (DCI) code from the lesson's Performance Expectation. NGSS DCI progressions present the same core idea at K–2, 3–5, 6–8 and 9–12 at increasing sophistication, so identify the conceptual model that students built in the prior grade band. That model becomes the scaffold's bridge and is named as the prerequisite in the Three-Dimensional Map. Typically it is a dependency within the same or an adjacent grade band, not a cascading cross-grade chain.

**Open up the observations.** Give students structured observation prompts or annotated diagrams so that they can make sense of what they see.

**Bridge to a data representation.** Provide a guided data table or a partial model template for students to populate.

**Keep the conflict visible.** R3 calls the sensemaking conflict non-negotiable. Where a prior conception clashes with an observation, do not smooth it over; help students name it with "I thought ____ but I observed ____. Now I think ____."

**Support the CER without writing it.** Offer a sentence support, and leave the explanation itself to the students.